**Async tools and the organization-wide per-minute limit**

Async tools change how Claude Managed Agents (beta) handles the server's limit on how much all of an organization's sessions do each minute: a tool call that meets the limit is retried by the server. Otherwise, a thread that meets it stops, and a `session.error` appears on that thread's own stream with a message naming a rate limit. In that case, let a minute pass before asking the agent to continue.